**`microsoftAuthBroker` and `microsoftAuthDefaultAccount`**

Both keys concern Microsoft 365 sign-in in Claude Desktop on 3P, the third-party deployment of the desktop app. `microsoftAuthBroker` is shown in the app as "Microsoft 365 native sign-in broker". `microsoftAuthDefaultAccount` is shown as "Microsoft 365 sign-in with the Windows account". They are managed-configuration keys in the Connectors category. Each can be set in an MDM profile or the local configuration file, or returned from a bootstrap server, unless its label says otherwise, and each also works with the Admin Console.